# Briefing: What an Owner Sees in a Business Pulse

**Subject:** the report layout set by the business-pulse output template in Anthropic's Small Business plugin.

**The top of the page.** A dated "Business Pulse" title comes first, followed by one overall status in green, yellow or red with a one-line summary. Directly beneath it, the TL;DR gives the three most important facts, each supported by a number and listed in order of importance. One of the template's samples is "Pipeline USD 128k weighted; two deals gone cold this week."

**The three status blocks.** Cash & Finance, Revenue & Sales and Pipeline follow in that order. Each heading shows its own green, yellow or red status, separate from the overall one.

**The calendar.** This Week comes next and lists meetings and deadlines. It is capped at 3–5 items, and internal-only calendar noise is left out.

**The messages.** The Watch List then gives a sender or source for each item needing attention, along with a one-line summary. If there is nothing to raise, the template tells Claude to write "No urgent threads detected." explicitly, so the owner knows the check ran.

**The action.** After the Watch List, "#1 Priority" names a single thing to act on today. The template asks for amounts, people and deadlines, and it cites "review cash flow" as the kind of vague wording to avoid.

**The close.** An Appendix ends the report. The full order after the overall status is therefore TL;DR, Cash & Finance, Revenue & Sales, Pipeline, This Week, Watch List, #1 Priority and Appendix.